The pie chart of Claude spend by campaign at a charity fundraising platform has grown a slice that no one created. Its label starts with `anthropic:unknown`, and the developer wants to move the cost to the correct campaign without guessing.

That text comes from the Usage and Cost Analytics API (beta header `analytics-usage-cost-2026-08-24`) when a report is grouped by `tags.claude_apps[<key>]`, the chat and session tag dimension. It appears when a member's Claude app sends a value that matches none of the values defined for the tag.

A second request finds the people involved:

1. Filter by the text that the row shows.
2. Group by `actor` instead of by the tag.

The resulting rows show whom to ask for the campaign value that was meant.